**Release notes for daily users: the Claude Code 2.1.335 interface**

Claude Code is Anthropic's agentic coding tool, usable in a terminal or an IDE. Version 2.1.335 adjusted how people type commands, open files and manage sessions.

*Typing commands.* Tab now completes arguments for six commands: `/model`, `/effort`, `/mcp`, `/advisor`, `/tui` and `/color`. In these, and in the `/plugin` and `/config` menus, pressing Enter runs the typed text. The exception is when the user has arrowed to a row.

*Opening files.* Click to view lets a user click a file path in a reply or tool row and see that file beside the chat, at the line named. It is limited to fullscreen outside VS Code, in a git repository, with a window 110 columns or wider.

*Mode names in VS Code.* The mode menu entry "Edit automatically" now reads "Accept edits", as in Desktop and the terminal.

*Plan mode in VS Code.* A session that the user put in plan mode reopens in plan mode after a reload, after a restart, or when opened from session history.

*Where VS Code sessions open.* The new setting `claudeCode.openSessionsInActiveGroup` opens sessions from the session list in the active editor group instead of a new one.

*VS Code shortcuts on Windows.* Alt+Y now focuses Claude and Shift+Alt+Y opens a new tab. The extension made the change since Windows takes Ctrl+Esc and Ctrl+Shift+Esc.